**Regex for Claude's coordinate replies keeps breaking**

*Parsing sentences for numbers. Fragile. Better way?*

Yes: use structured outputs, the Claude API feature that lets you define a schema for the response. With a schema in place, the coordinates arrive as machine-readable JSON rather than prose, and the regex goes away. A suitable design is an object holding an `[x1, y1, x2, y2]` array for every element Claude detects. With field names of your choosing, a result could look like this:

```json
{
  "elements": [
    {"label": "search field", "box": [40, 22, 610, 64]},
    {"label": "submit button", "box": [628, 22, 742, 64]}
  ]
}
```

Still ask for pixel coordinates in the prompt. The numbers refer to the image after Claude resizes it, so pre-resize or rescale accordingly.